**Porting a tag filter from a raw URL to the SDK**

*I'm moving our Usage and Cost Analytics API calls to the C# SDK. Do I pass the whole `tags[claude_project][cost_code][]=CC-4410` string somewhere? I also assume the SDK keeps it out of the URL.*

You pass a nested structure instead of that string. The filter goes in the `tags` parameter (`Tags` in C# and Go, `--tags` in the `ant` CLI), with each key and its values under `claude_project` (`ClaudeProject` in C# and Go, `claudeProject` in Java and PHP). In JSON:

```json
{"claude_project": {"cost_code": ["CC-4410"]}}
```

Your second assumption is wrong. The SDK and CLI turn this parameter into the same URL form, so the key and value can still appear in request logs. Project tag filtering is in beta under `analytics-usage-cost-2026-08-24`.